# Troubleshooting: 400 and 404 errors from `organization_id` on List Plugin Marketplaces

`GET /v1/organizations/plugin_marketplaces` in the Claude API lists the marketplaces that an organization's Plugins live in. Its `organization_id` query parameter selects a child organization to read in place of the one the key was created in, and only some keys may use it that way.

**The request returns a 400.** The value is neither the organization's UUID nor its `org_`-prefixed ID. Replace it with one of those two forms.

**The request returns a 404.** Check three causes:

1. *The key cannot read other organizations.* Reading a child requires a `read:org_audit` or `read:compliance_org_data` key that was created for all of a parent organization's linked organizations. Every other key, such as an Admin API key with only `read:plugins`, may pass nothing but its own organization's ID.
2. *The target is outside the family.* An organization that is not a child of the key's parent gives a 404.
3. *The Plugins API is not available in the target.* The API is for Claude Enterprise organizations alone. It excludes Claude Platform (Claude Console) organizations and organizations that have HIPAA readiness enabled.

**The parameter was left out.** That is fine for most keys, but a key with no organization of its own has to send `organization_id` on every call.

**The credential may be the wrong type.** The endpoint takes an Admin API key scoped `read:plugins` or `read:org_audit`, or a Compliance Access Key scoped `read:compliance_org_data`. With a Compliance Access Key, confirm that the Compliance API is still enabled, since that scope is accepted only while it is.